**Get Workspace and Update Workspace**

Get Workspace and Update Workspace are two operations of the Claude platform's Workspaces API that act on a single workspace. They share the path `/v1/organizations/workspaces/{workspace_id}`, where `{workspace_id}` stands for the ID of the workspace in question. Get Workspace uses the GET method to retrieve it, and Update Workspace uses the POST method to change it.

```
GET  /v1/organizations/workspaces/{workspace_id}
POST /v1/organizations/workspaces/{workspace_id}
```